Sometimes Outlook for Mac shows `Tag: 9n156` in the Claude Office add-in even though the organization's Entra app is already registered in the correct Microsoft cloud. With the usual cause ruled out, the next place for the admin to look is Conditional Access, according to the Entra app guide shipped with the claude-for-msft-365-install plugin. One grant there blocks nested app authentication (NAA). The grant is deprecated and is named *Require approved client app*.